**Haiku main model with an Opus advisor**

The Haiku main plus Opus advisor pairing in Claude Code combines the lowest-cost main model with strong planning. Haiku runs the session, and Opus is the advisor, the second model that Claude consults at key moments through the deprecated advisor tool. The cost is higher than Haiku alone but lower than switching the main model to Sonnet or Opus. Haiku 4.5 accepts Opus as advisor, while Haiku 5.5 accepts Opus 4.7 or later and requires Claude Code v2.1.293 or later.